Asking is required, and approval is Anthropic's decision, when a Microsoft Foundry customer wants zero data retention for calls to Claude. The choice between Hosted on Anthropic and Hosted on Azure doesn't rule it out, since both options offer it, but only eligible customers can receive it. Send the request to your Microsoft seller or your Anthropic account team, and ask for the arrangement by its name: legacy zero data retention, abbreviated Legacy ZDR.